**Pull Request Review: Setup Scripts for PHP, Ruby and Rust Clients**

The change under review adds install scripts for three services that will call Claude Models on Google Cloud (Google managed) through the Anthropic client SDK. As submitted:

```bash
# PHP service
composer require anthropic-ai/sdk
# Ruby service
bundle add anthropic
# Rust service
cargo add anthropic
```

**Comment 1, PHP.** The Composer line should request `google/auth` alongside the SDK. The class this service will use is `Anthropic\Vertex\Client`.

**Comment 2, Ruby.** A second gem, `googleauth`, is missing. Ruby's client for this platform is `Anthropic::VertexClient`.

**Comment 3, Rust.** Enable the crate's `vertex` feature so that the service can use `vertex::Client`, and add `tokio` with the `macros` and `rt-multi-thread` features.

The corrected scripts:

```bash
# PHP service
composer require anthropic-ai/sdk google/auth
# Ruby service
bundle add anthropic
bundle add googleauth
# Rust service
cargo add anthropic --features vertex
cargo add tokio --features macros,rt-multi-thread
```

**Comment 4, naming.** The description calls all three clients `AnthropicVertex`. That is the general name for the SDK's support of this platform, but several languages spell it their own way. Besides the three above, C# has `AnthropicVertexClient`, Go has `vertex.WithGoogleAuth()`, and Java has `VertexBackend`.

**Comment 5, credentials.** The SDK client signs in with Google Cloud's Application Default Credentials. Please tell developers that they might have to run `gcloud auth application-default login` to set those up.

**Comment 6, smoke test.** The proposed final step uses the `ant` CLI, which can't be used against Claude Models on Google Cloud (Google managed) because it doesn't support the offering. Replace it with an SDK call or a cURL request.